When a US state regulator posts its news only as an HTML page, there is no feed to subscribe to. The recommended handling is either to mark that regulator as "manual" or to watch its page with change detection. This advice appears in the Regulatory Source Catalog used by reg-feed-watcher, a skill in Anthropic's regulatory-legal plugin (claude-for-legal repository). The same catalog admits that its state list is uneven, since states with active privacy or consumer protection enforcement were put first.